Claude for Government is Anthropic's FedRAMP High offering, FedRAMP being a certification for cloud services. It includes admin-managed connectors, among them Microsoft 365, along with web search and skills. Anthropic notes that the product is not at full feature parity with Claude Enterprise. As examples of the gap, Claude for Government has no web-based experience and no mobile access.